While preparing a piece on scientific software teams that use AI coding tools, a science journalist profiles a Seattle protein research group. Her editor asks whether anyone at the AI company has a past tie to the group that readers should know about.

There is one. Dario Amodei, co-founder of Anthropic, was previously a member of the MacCoss Lab at the University of Washington. Anthropic notes this in a footnote to its article "Onboarding Claude Code like a new developer: Lessons from 17 years of development." That article covers Skyline, the lab's open source protein analysis software, in active development since 2008, and its principal developer Brendan MacLean. MacLean is a Claude Developer Ambassador, and his lab is part of Anthropic's Claude for Open Source program. The journalist can report Amodei's earlier membership alongside those two connections.